**Q: Our system prompt and tool descriptions date from older Claude models. If we audit them, the prompt can only get shorter and faster, right?**

Not necessarily. Auditing instructions, skills and tool descriptions written for older Claude models is a valid way to trim input, and fewer uncached input tokens means a shorter time to first token on the Claude API. An audit can also go the other way in places: when a tool is under-described, the fix can make its description longer.

For that reason, treat the audit's diff as you would any other latency change and time it. Check quality on your eval too, since the edits change what the model sees. Because they touch `system` or `tools`, apply them between conversations, where they won't restart the prompt cache partway through one.